Five design areas make up the scope of the Zoom plugin's workflow for meeting bots. They run from the bot's architecture and its strategy for joining a meeting, through the handling of real-time media and transcripts, to backend orchestration. The fifth area combines storage, post-processing, and event flow design. The workflow that covers them is `/build-zoom-bot`, a skill in the partner-built Zoom plugin for Claude in the `anthropics/knowledge-work-plugins` repository.